In mid-January 2027, tickets pile up at an insurance company's service desk: analysts see a new warning in Claude Desktop, and the administrator wants it gone.

From January 6, 2027, Claude Desktop 19.9903.1 or later shows users this warning where `inferenceGatewayAutoModeServerChecks` is `false` and Auto mode is allowed. That key, when `false`, has Claude Code's built-in safety check review Auto mode's actions in place of the model provider behind the LLM gateway. The built-in check ends on February 16, 2027.

Two changes clear the warning. The administrator can remove the key once the Auto mode check test passes, which shows that the gateway passes the provider's review through. Alternatively, she can turn off **Allow Auto mode** (`autoModeEnabled`).

If the gateway work is still under way, setting `disableConfigDeprecationWarnings` to `true` hides the warning, but only until 24 hours before the built-in check ends.